**Which frontmatter fields does SKILL.md require?**

*New to Agent Skills. What's the minimum I have to put in the YAML block of `SKILL.md`?*

Two fields are required: `name` and `description`. A minimal YAML frontmatter block for the Skill's `SKILL.md` file looks like this:

```yaml
---
name: processing-pdfs
description: Extracts text from PDF files. Use when the user asks to read the text of a PDF.
---
```

These two values are the Skill's metadata, the only part pre-loaded at startup. Each has limits. `name` allows at most 64 characters and `description` at most 1,024, and neither may contain XML tags. The `description` must be non-empty and should state what the Skill does and when to use it.